# Worked Example: A Handler That Fires Twice

A developer's iOS app embeds the Zoom Meeting SDK. Meetings can be joined, but one event handler sometimes runs twice and at other times seems not to run. The developer opens the Meeting SDK iOS preflight runbook from the partner-built Zoom plugin for Claude.

The runbook's fast decision tree has an entry for this symptom. Random event behavior, it says, points to listeners attached multiple times or detached too early. The developer therefore traces where each listener is added and where it is removed.

To see where registration belongs, the developer compares the app with the runbook's four-step lifecycle. Event handlers are registered in step one, along with SDK initialization. Authentication of the SDK session/token comes second. Joining or starting the meeting or webinar with role-appropriate credentials is third, and handling in-meeting events and network/media state updates is fourth.

Next the developer reviews the handlers themselves. The runbook asks that callback, promise and event handlers be idempotent, meaning that running one again does not repeat its effect, so that duplicate actions are avoided. It also calls for explicit handling of reconnect and waiting-room transitions, and for correlating meeting/session state changes with the participant's identity and role.

Removal is the last thing to examine. Under cleanup, the runbook places the removal of listeners and subscriptions in component or app teardown, and it says to leave the meeting and release SDK resources cleanly. Since the fix will ship in an update, the developer also follows the instruction to re-check the quarterly version enforcement windows before release updates.